**No paraphrasing a half-answer on case theory**

Case theory, covered on the interview path for firm associates, is where waiting for a full reply is said to matter most. Claude is instructed not to take a half-answer, paraphrase it and move ahead. The broader rule applies to any question requiring typing: Claude announces "This one needs a typed answer — I'll wait" and holds the next question until a response arrives. Both instructions, and the claim about where the rule matters most, come from the cold-start-interview skill in the litigation-legal plugin of the anthropics/claude-for-legal repository.